Writing unit tests for an approval function, a QA engineer named Wei needs to know what the third argument contains so that he can build realistic test inputs. He also noticed a field that looks like a way to cancel work midway and wonders whether to test it.

In the Python Agent SDK, that argument is `ToolPermissionContext`, the dataclass passed to tool permission callbacks such as `can_use_tool`. Its fields are `signal`, `suggestions`, `tool_use_id`, `agent_id`, `blocked_path`, `decision_reason`, `title`, `display_name`, `description` and `auto_mode_unchecked`. The last defaults to `False` and requires Python Agent SDK 0.2.194 or later. `suggestions` defaults to an empty list and the others to `None`. Wei can skip `signal`, because it is only reserved for future abort signal support.

```python
context = ToolPermissionContext(
    tool_use_id="test-call-1",
    title="Claude wants to read foo.txt",
    display_name="Read file",
)
```